A runner, in an eval for a Claude app, is the means of executing the app against each input example. It is usually a plain Python script, but a CLI, a pytest suite or anything else that suits the stack is acceptable. The `claude-api` skill's `/claude-api build-eval` workflow imposes no framework: Claude reads how the codebase is already structured and fits the eval into it.